On day three of a week-long archive migration for a radio station, the engineer edits the agent so that its actions stop needing sign-off. New jobs behave as hoped, but the migration itself keeps pausing.

This is expected in Claude Managed Agents (beta). Permission policies, the rules for which tool calls can run, belong to the toolset configuration, and a running session keeps the toolset configuration it was created with. Updating the agent from `always_ask` (each call waits for approval) to `always_allow` (no check) affects only sessions created afterward.

To change the migration already in progress, the engineer updates that session's tools. The same holds in the stricter direction: tightening the agent's policy leaves existing sessions on the looser one until their own tools are updated.